**`/terminal-setup` for Shift+Enter**

`/terminal-setup` is a Claude Code command that writes a Shift+Enter keybinding into the terminal's configuration file for VS Code, Cursor, Devin Desktop, Alacritty before 0.16, and Zed. One run is enough to make Shift+Enter insert a newline in those terminals.

```
/terminal-setup
```

Run it directly in the host terminal and not inside tmux or screen, since the command needs to write to the host terminal's configuration. If you later work inside tmux, Shift+Enter also requires tmux configuration.